Two developers compare screens after hearing good news from Anthropic. One builds a brewery's internal inventory assistant, the other a museum supplier's staff catalog tool, and their approval messages offer different buttons.

Both are looking at the Enterprise Frontier Safeguards (EFS, in beta) application page in the Verification Portal. The brewery's page reads **Approved**, with **Finish setup**, so that developer goes on to the Finish setup step.

The supplier's page reads **You're approved**, with **Set up organizations**, which means the EFS terms aren't open to that company. To pursue EFS, its developer clicks **Contact support**. Where Legacy zero data retention (Legacy ZDR) applies, the supplier can still get the data retention exemption in Finish setup. The exemption lets eligible internal-use organizations use supported Covered Models, the models that require data retention, under Legacy ZDR.